**How rollup mode aggregates fields in Get Skill Usage**

Rollup mode, enabled by `starting_date` on the Claude API's `GET /v1/organizations/analytics/skills` (Claude Enterprise, `read:analytics` scope), treats fields in two ways. Addable counters are summed across the days of the range. A distinct count is never summed where summing could double-count. Its range value is one of four things: recomputed exactly over the window, approximate with typical error under 2%, null, or an exact per-day sum. The last case applies to creation-event counts, whose per-day values cannot overlap. Each field's own description says which treatment it gets.